**Returning an image or a text file from an MCP server**

To deliver a PNG image as a resource, a Model Context Protocol (MCP) server base64-encodes the binary data and places the result in `blob`. A plain text file has its characters placed in `text` instead. Both cases appear below with their `uri` and `mimeType`:

```json
{"uri": "file:///example.png", "mimeType": "image/png", "blob": "base64-encoded-data"}
```

```json
{"uri": "file:///example.txt", "mimeType": "text/plain", "text": "Resource content"}
```

These shapes are the binary and text forms of resource contents in specification version 2026-07-28.